**When my MCP tool finishes, where does the result actually go? I've seen two different fields.**

Both fields are legitimate. Under the Model Context Protocol (MCP) specification version 2026-07-28, a tool result may carry unstructured content, structured content, or both. Unstructured content goes in the `content` field, which can hold several items at once, and those items can be of different types, such as a text item followed by an image. Structured content goes in the `structuredContent` field as a JSON value. Use `content` for items like text, images and audio, and use `structuredContent` to return data as a JSON value. A tool that fills `structuredContent` SHOULD also put the serialized JSON in a text item in `content` for backwards compatibility.